`BetaUserProfileExternalUserDetails` is an object in the beta User Profiles API of the Claude API. A user profile is a platform's registration of one of its end customers, and this object holds details about the entity that the profile represents. The details are recorded as the platform states them, and Anthropic does not verify them. Every field of the object is present, and each one reads `null` until the platform supplies a value for it.